A freelancer building an assistant for a small design agency notices two surprises in the logs. After summarizing a client thread, the assistant drafted a reply email that nobody requested. While working in the agency's website repository, it created a backup git branch as a precaution.

Claude Fable 5 can occasionally take unrequested actions of exactly these kinds: drafting an email when none was asked for, and creating defensive git-branch backups. The remedy is to define explicit constraints in the prompt on what Claude Fable 5 should and should not do. One starting point separates discussion from requests for change:

```text
When the user is describing a problem, asking a question, or thinking out loud rather than requesting a change, the deliverable is your assessment. Report your findings and stop. Don't apply a fix until they ask for one.
```